The exam-type gate is a step marked "do not skip" in the `bar-prep-questions` skill of the law-student plugin in Anthropic's claude-for-legal repository. When the student's practice profile lacks the exam format or the jurisdiction, the gate tells Claude to ask before generating any questions. Claude is to ask which exam the student is sitting: the NextGen Bar Exam, the traditional Uniform Bar Exam (UBE), or a state-specific exam. It also asks for the jurisdiction, since the scope of what is tested depends on both answers.